**Q: We sell inventory through PubMatic on a Publisher account. My understanding is that the Claude connector goes beyond pulling reports and can change deals too. Have I got that right?**

You have. For Publisher accounts, the PubMatic MCP connector for Claude lists three capabilities. Reporting and insights covers publisher performance and deal troubleshooting. Deal and PMP operations let you create, update, pause, and resume deals. Inventory lets you create sites and ad tags. So a publisher can check performance, troubleshoot a deal, and then pause or update it through conversational prompts in Claude. The connector displays only the tools that your authenticated PubMatic account is entitled to use.